**Which C# names let a Claude test-runner tool finish later?**

A test suite that needs four minutes can be acknowledged immediately and reported afterward, a Messages API feature called async tools. The acknowledgment in the Claude C# SDK is a `ToolResultBlockParam` with `Status = ToolResultBlockParamStatus.Running`. The request also needs the wait tool, whose calls the application answers once results arrive or the wait ends; add `new WaitTool20261101 { MaxWaitSeconds = 600 }` to the `List<ToolUnion>`. So that a short API overload doesn't end the loop mid-run, create the client with 10 retries: `AnthropicClient client = new() { MaxRetries = 10 };`.